**`token_endpoint`, `client_id` and the other locked fields**

`token_endpoint` and `client_id` are fixed once a vault credential exists in Claude Managed Agents (beta), and so are `mcp_server_url` and `secret_name`. An update cannot alter any of the four. To get a different value, archive the credential and create a new one. Archiving purges the stored secret and frees the key for the replacement, so the new credential has to be given its secret value again.